Summary fragments and answer fragments live in different fields when Claude's thinking summary is streamed over the Claude API with `display` set to `"summarized"`. Pieces of the summary sit in `delta.thinking`, and pieces of the reply sit in `delta.text`. Both come inside `content_block_delta` events, so the handler checks the delta's type before reading a field: `thinking_delta` for the former and `text_delta` for the latter. In the Anthropic Python SDK:

```python
if event.type == "content_block_delta":
    if event.delta.type == "thinking_delta":
        print(event.delta.thinking, end="", flush=True)
    elif event.delta.type == "text_delta":
        print(event.delta.text, end="", flush=True)
```